**So I've got my `SKILL.md` working, which is great, but is an Agent Skill limited to that one file? What else could I package with it?**

A Skill is a directory, and it can bundle three kinds of additional material next to `SKILL.md`. The first is further instructions: extra Markdown files, for example `FORMS.md` or `REFERENCE.md`, that hold specialized guidance and workflows. The second is code, meaning executable scripts like `fill_form.py` or `validate.py` that Claude runs with bash. The third is resources, which are reference materials such as database schemas, API documentation, templates or examples. Claude accesses any of these bundled files only when they are referenced.